An IT administrator, Owen, is writing the setup checklist for new developers who will test the company's MCP servers, the programs that give Claude tools to call. He has left a blank line for "install the testing tool" and is looking for an installer to link.

That line can go. The MCP Inspector doesn't have to be installed first. Node.js comes with the `npx` command, which downloads and starts the Inspector in one step:

```bash
npx @modelcontextprotocol/inspector python path/to/server.py
```

What Owen's checklist does need is Node.js itself, in a recent version; the Inspector's documentation lists which version it requires. For developers testing Python servers, the checklist should also say to run the command in the virtual environment where the MCP Python SDK is installed.